**Field guide to the five `Anthropic*` managed policies on AWS**

AWS IAM controls access to Claude Platform on AWS through actions prefixed `aws-external-anthropic`. AWS supplies five ready-made policies for the service, and every one of them applies to `Resource: "*"` rather than to a single workspace.

**`AnthropicFullAccess`.** This is the broadest policy. It grants `aws-external-anthropic:*`, which includes `AssumeConsole`, the action a principal needs to open the Claude Console.

**`AnthropicReadOnlyAccess`.** It contains `Get*`, `List*` and `CallWithBearerToken`, the action used for API key authentication.

**`AnthropicInferenceAccess`.** It holds the three read-only entries above plus five actions for model calls: `CreateInference`, `CountTokens`, `CreateBatchInference`, `CancelBatchInference` and `DeleteBatchInference`. A holder cannot create or delete files or change workspaces, and cannot manage skills, user profiles, encryption keys or telemetry destinations.

**`AnthropicLimitedAccess`.** It starts from everything in `AnthropicInferenceAccess` and adds the complete set of Claude Managed Agents actions: agents, sessions, environments, vaults, memory stores, webhooks and self-hosted environment work. It includes `AssumeConsole` only under a condition, so attaching it is not an unconditional grant of console access.

**`AnthropicSelfHostedEnvironmentAccess`.** This policy is for the principal that a self-hosted sandbox's environment worker authenticates as, and no narrower managed policy can run such a worker. It uses no wildcards and names six actions: `GetEnvironment`, `ProcessEnvironmentWork`, `GetSession`, `UpdateSession`, `GetSkill` and `CallWithBearerToken`.

Only two of the five can open the Claude Console: `AnthropicFullAccess` outright and `AnthropicLimitedAccess` conditionally. The remaining path is a custom policy that grants `aws-external-anthropic:AssumeConsole`. A role that is meant to stay inside one workspace should not receive that action.